**No user ID, no groups, maybe no app: a test request at your endpoint**

Your Inference hooks server (Claude Enterprise only) may receive a request whose `actor.id` is null, whose `actor.groups` is null or missing, and whose `source.client` is possibly `null` or missing too. That combination is expected when an administrator runs **Test connection** against the endpoint, so code that requires those values will stumble on it. The label to look for is `config-test` in `source.application`, a value that connection tests share with automatic circuit-breaker recovery checks.